Six engineers on a drone-mapping product are about to start using Claude Code through the company's Claude Console account. Their manager drafts a checklist: set up a separate area so coding traffic doesn't mix with the production image-captioning workload, then invite each engineer to it.

Neither step is needed. The first time an organization member signs in to Claude Code with their Claude Console account, Anthropic automatically creates a workspace named **Claude Code** in the organization and adds that member. Each engineer who signs in afterward is added the same way. A workspace is a compartment for API usage within an organization, and this one keeps Claude Code traffic apart from other API workloads.

A warning does belong on the checklist. If the Claude Code workspace is archived, Claude Code sign-in through Console billing is disabled for the whole organization.